A recurring run in Claude Cowork can end up waiting for your reply, or it can complete without one of the connector tools it was meant to use. Both outcomes may happen when a scheduled task relies on a connector tool that Claude is required to ask about before using. The setting behind this behavior is "Always ask," so it is worth checking on any connector tool that your scheduled tasks use.